A long Claude API conversation may need its history shrunk through context editing or compaction, and it may also gain from uploading less on each call. The smaller upload comes from a message thread. If the thread rules out a feature the workload depends on, time one version with the thread and another with that feature, then compare them. Should a replacement be adopted so the thread can stay, rerun the recall check on the eval, because the model's input is now different.